**Since our old config for self-hosted Claude Managed Agents worked fine before the upgrade, I can reuse it untouched for the rollback, can't I?**

No. Those files can hand back access that you took away later. Repeat these changes in them:

- **Sign-in issuers:** set `auth.issuers` to its current value, or one person might be able to pass as another.
- **Removed access:** delete anything the new files don't allow, such as a group's role or an allowed host.
- **Credentials:** update every credential you replaced during or after the upgrade.
- **Egress gateway:** if you enabled it after the upgrade, enable it in the old files as well, or sandboxes regain their earlier network access.